A client that gets HTTP status 403 while changing an organization member's role through the Claude API can read `error.details.error_code` in the response body. Apart from the general HTTP errors shared by all methods, the beta Update User endpoint, `POST /v1/organizations/users/{user_id}`, has one specific code listed for that field, paired with status 403: `sandbox_egress_restricted`.